**Q: Anry plugin: what's included?**

Two items appear under "What's included" on the Claude marketplace listing for Anry, the plugin from Flowganise Pty Ltd that links Claude to your website and ads. The first is a connector that shares the plugin's name, Anry, and it connects to `mcp.anry.io`. The second is a component called `anry-bootstrap`, whose description says to use it for questions about a site, such as its revenue, conversions or paid ads performance. If you want to know which address the Anry plugin connects to, the one given for its connector is `mcp.anry.io`.